The `tools` array in the params of a Model Context Protocol (MCP) `sampling/createMessage` request holds tool definitions written with `name`, `description` and `inputSchema`. The fragment below offers a `get_weather` tool to the LLM that the client samples. A client that has not declared `ClientCapabilities.sampling.tools` MUST return an error for such a request. Sampling is deprecated as of protocol version 2026-07-28 (SEP-2577).

```json
"tools": [
  {
    "name": "get_weather",
    "description": "Get current weather for a city",
    "inputSchema": {
      "type": "object",
      "properties": { "city": { "type": "string" } },
      "required": ["city"]
    }
  }
],
"toolChoice": { "mode": "auto" },
"maxTokens": 1000
```